Two practices improve a draft from Claude Cowork, such as a sales pipeline review doc. The first is adding an example to match: drop a document you like into the working folder that Cowork reads from, and Cowork matches its structure and voice. The second is asking it to flag uncertainty by adding "flag anything you're not confident about" to the prompt, which shows you where to look first during review.